A garden irrigation scheduler must trigger a single weather lookup on every run. A prose reply breaks the job, and so do two lookups.

Claude Opus 5 (`claude-opus-5`) supports forced tool use, so the Claude API can require exactly one call from it. The request pairs `tool_choice` type `any` with `disable_parallel_tool_use`, the flag that turns off multiple calls per response. In the Python SDK:

```python
client = Anthropic()

response = client.messages.create(
    model="claude-opus-5",
    max_tokens=1024,
    tools=[
        {
            "name": "get_weather",
            "description": "Get the current weather in a given location",
            "input_schema": {
                "type": "object",
                "properties": {"location": {"type": "string"}},
                "required": ["location"],
            },
        }
    ],
    tool_choice={"type": "any", "disable_parallel_tool_use": True},
    messages=[
        {"role": "user", "content": "What is the weather in San Francisco, CA?"}
    ],
)
print(response.content)
```

The model choice matters, because models without forced tool use return a 400 error for type `any`.